**Can I bump up parallel requests halfway through my Claude latency search so the eval finishes sooner? And what if concurrency is the thing I want to test?**

Keep it where it started. In a measured latency search, where many changes to a Claude workload are compared on an eval, total concurrency is settled along with the decision rules and stays fixed for the whole search.

The approach differs when concurrency is itself the lever under test, or when the lever is the number of items per request. In those two cases, time the whole job, and run it at the concurrency that production uses.